**Piloting Claude Code sign-in with one group**

Rolling out console-managed Claude Code to a small group first is possible when the organization has a parent organization. In the Enterprise Admin Console, the administrator opens **Organization settings > People > Permission policies**, selects the group's policy, and finds its **Claude Code** section. The organization-wide location is **Organization settings > Products > Claude Code**. In both places the control is the **Allow sign-in from Claude Code in terminals and IDEs** switch, and **Save changes** confirms it. A gateway or Amazon Bedrock proxy with the `broker` sign-in flow uses another procedure.